**`isLocalDevMcpEnabled: false` in Claude Desktop v3.1623.0**

`isLocalDevMcpEnabled` set to `false` reached further from Claude Desktop v3.1623.0 (2026-10-20). It began to also stop local MCP servers from three places: plugins, including the organization's marketplaces but not the org-plugins directory; Claude Code's `managed-mcp.json`, if the servers use `${VAR}`; and, in Code, Claude Code's own configuration files. Two days later, v3.1623.4 (2026-10-22) let a `managed-mcp.json` server run when `${VAR}` appears only in its `env` values.